**A report with zero plugins and a manifest error code**

In a plugin marketplace validation report from the Claude API, `total_plugin_count` is 0 when `marketplace.json` could not be read, and `manifest_error` is set when nothing could be validated. The example response of Validate Plugin Marketplace Archive (`POST /v1/organizations/plugin_marketplaces/validate_archive`) combines these values in an excerpt like this:

```json
"total_plugin_count": 0,
"valid": false,
"manifest_error_code": "marketplace_sync_manifest_not_found"
```

The identifier shown in `manifest_error_code` is `marketplace_sync_manifest_not_found`. Calling the endpoint requires a Claude Enterprise organization; it is closed to Claude Console organizations and to those with HIPAA readiness enabled.